**The same destructive action is blocked a second time**

After you tell Claude that a blocked destructive step is fine, a later repeat of that step can be stopped again. In Claude Code's auto mode, the classifier model that checks actions counts a conversational approval as applying to a single destructive action, except when you gave it as a standing approval. If the action is part of a routine pattern and you are tired of clearing it every time, put that pattern in `autoMode.allow`.